**Which Claude plan do you need to reach a given audience?**

To give a whole group access to a Claude artifact at once, you need the Enterprise plan, the only one with group sharing. Reaching your entire organization, or selected colleagues inside it, takes either Team or Enterprise. If a link that anyone can open is enough, all six plans offer it: Free, Pro, Max, Ultra, Team and Enterprise. Free users can share links only for docs, slides and sheets, and only once their account is 30 days old or older.